**Q: I wrote a Skill in Claude Cowork for my morning summary, but I have to kick it off by hand each day. Can it start by itself?**

It can, with a scheduled task. Scheduled tasks run a prompt at a set time and have access to everything you've connected, meaning the tools you linked through connectors. A Skill (an instruction file for a repeatable task) can therefore run on a schedule, such as every weekday at 9am, without you starting it. To set one up, ask Claude in any conversation, for example: "Run my morning summary skill every weekday at 9am."